**How many test cases do I need to cover an already-linked customer approving our app a second time?**

Plan for three outcomes. In Linked billing (beta on Claude Platform), a connection ties a customer's Claude organization to one of your user profiles. If you send the customer to approve for a profile that already has one, the code exchange's result depends on the connection's scopes and the newly approved scopes:

- **`billing:attribution` approved again:** the connection ID stays the same and a new access token comes back. Store the token.
- **`billing:attribution offline_access` approved again:** the exchange returns `invalid_grant` and the connection is untouched. For new OAuth tokens, unlink and relink.
- **Different scopes approved:** the earlier connection and its OAuth tokens end, and a new connection with a new ID replaces them. Store the new ID and tokens.